Sending the same create call twice for one end customer leaves you with two Claude Platform user profiles. Repeating your own customer identifier in `reference_id` doesn't prevent the duplicate. To keep one profile per customer, make the call once, often during onboarding and always ahead of the first request sent with the ID. Save that ID on your customer record and read it from there afterward. Duplicates arise because `POST /v1/user_profiles` is not idempotent.